Two channels can lose data in one Terraform apply for Claude Tag (beta API, Claude Enterprise organizations only). The channel the resource used to describe is removed, and you can't undo that. The channel it now describes has omitted settings cleared, as on a first apply, provided it was already set up. Terraform does this because it replaces the resource instead of updating it in place, and the trigger is a change to the `slack` argument of `anthropic_beta_claude_tag_slack_channel`.